A junior developer is reviewing a teammate's TypeScript infrastructure program and gets stuck on how some values are handled. The code uses `Output<T>` and calls `apply()`, and he is unsure whether the usage is right.

The Pulumi plugin for Claude includes `pulumi-best-practices` for situations like his. Its description says to load it when the user is writing, reviewing or debugging Pulumi TypeScript/Python programs, and when the user asks about `Output<T>` or `apply()` usage. His review matches on both counts: it is a Pulumi program in one of the two named languages, and the question concerns those two identifiers. The skill is also meant for users who want to create `ComponentResource` classes or who need to refactor resources. Should the review lead to restructuring the program, the same skill applies to that work.